A help-desk tool lets a support engineer hand Claude a dashboard tab that has been open all morning and is showing blank charts. The app connects its browser automation to that tab, Claude asks for the network log, and the answer is empty. The engineer concludes the dashboard never requested any data.

That conclusion doesn't follow. In the browser use tool (`browser_toolset_20260801`), the optional `read_console` and `read_network` members return a tab's console entries and network requests, but entries exist only from the moment your browser automation attached to the tab. The morning's requests happened before that moment, so the log has no record of them.

Read an empty result on an already-open tab as "nothing captured", never as proof of no traffic. Each read also returns only entries accumulated since the previous read of that tab.